When Claude Desktop gets a 404 while fetching its configuration from a Claude apps gateway, check whether the user's policy has opted in. The gateway serves `/user/bootstrap` only when the policy in `gateway.yaml` that matches the user contains a `desktop` key, and the gateway server must run Claude Code v2.1.203 or later. The key may be empty, written as `desktop: {}`. To cover many policies at once, add a `desktop` key to the `match: {}` base layer, and each policy inheriting that layer is opted in.